**Q: Which tools does the TwinMind connector give Claude? Exact names, please.**

The TwinMind connector for Claude provides four tools:

- `fetch`
- `search`
- `summary_search`
- `todo_search`

TwinMind is an AI meeting memory app that captures and transcribes meetings, and these four names appear under "Tools" in its Claude marketplace listing. The same listing describes three things that Claude can do with the connector as a whole: search meeting notes and summaries, retrieve tasks and action items assigned to the user across meetings, and fetch complete summaries and transcripts.